Seven skills divide up the work on a Meta ad account. Auditing belongs to `meta-account-audit`, competing audiences to `meta-audience-overlap`, and budgets and bid strategies to `meta-budget-bid-review`. Planning a campaign falls to `meta-campaign-build`, worn-out ads to `meta-creative-fatigue`, instant forms to `meta-lead-ads`, and the pixel and Conversions API setup to `meta-pixel-capi-check`. Together they make up the skills in the Claude marketplace plugin Meta Ads Skills by PaidSync.ai.